Access Transparency has two triggers shared by Claude Platform, Claude Models on Google Cloud (Anthropic managed) and Claude Platform on AWS. One is turning on Enterprise Frontier Safeguards (EFS), which is in beta, for a workspace. The other is attaching a customer-managed key to a workspace. Either action enables it for that single workspace. What it does is record Anthropic personnel access to the data that it covers, and after it's on you can't turn it off.